The migration checklist for a radio station's show-notes generator covers code, testing, and cutover from Amazon Bedrock to Claude Platform on AWS. It has no billing step, because the developer assumes the station's Bedrock discount comes along with the AWS account.

One step belongs at the top of the list. A customer with an existing Amazon Bedrock private offer should contact its Anthropic or AWS account representative before getting started with Claude Platform on AWS, so that its discounts are applied correctly. The two platforms bill differently: the cloud provider invoices Bedrock, while Claude Platform on AWS is Anthropic-operated and bills through AWS Marketplace.

Waiting for the first invoice is too late for the usage on it. Discounts cannot be applied retroactively to usage incurred before the private offer is accepted, so the conversation should come before even the test traffic.